**Quick sanity check before I ship: a helper that truncates earlier tool outputs in the message history, then resends everything to Claude Haiku 5.5. Safe?**

No. Claude Haiku 5.5 is one of the models with preserved thinking, along with Claude Sonnet 5.5, Claude Opus 5.5 and Claude Fable 5.2. On these models, once your application edits an earlier turn, the thinking blocks that already follow that turn become invalid. Truncating a tool result is exactly that kind of edit, and the Claude API can then reject the request with a 400 error. Leave earlier turns as you sent them. If the goal is a shorter history on a long agent loop, use server-side compaction, which doesn't count as rewriting a tool result.